A missing `message_stop` on a continue stream triggers a two-step recovery for Claude message threads (beta, header `message-threads-2026-08-12`), which are conversations the Messages API stores server-side. Step one is to send the identical continue request once more. Step two applies if that retry is answered with the 400 error code `thread_already_continued` or `thread_continue_in_flight`: replay, meaning send the full conversation from your own copy in a new create request with `"thread": {"type": "create"}`.